An advisor preparing for a client review sees a household's held-away alternative investments summarized in one line, with the detail left to the `/alts-brief` skill. That line carries three things: a count of positions, the alts platform's own total and its as-of dates if it supplied one, and the upcoming capital calls it returned. A total added up by Claude from individual rows is not allowed, and neither lockups nor performance appear. The line is cited to the platform and comes from the held-away alts check in `/pre-meeting`, a skill in Anthropic's Claude for Financial Advisors plugin.